`anthropic._legacy_response.LegacyAPIResponse` is the type that `.with_raw_response` returned in the `anthropic` Python SDK 0.x. When a project upgrades to 1.x, every import and type annotation that names it is replaced. Use `anthropic.APIResponse` where the value comes from a sync client and `anthropic.AsyncAPIResponse` where it comes from an async one.

```python
# 0.x
from anthropic._legacy_response import LegacyAPIResponse

# 1.x
from anthropic import APIResponse, AsyncAPIResponse
```